**Q: What does the Freshservice plugin give Claude for the service catalog? I'd like to find an item and request it.**

Five service catalog tools appear on the Freshservice plugin's Claude marketplace listing. Four of them are fetch tools: `fetchServiceCatalogItem`, `fetchServiceCatalogItems`, `fetchServiceCatalogItemSearch` and `fetchServiceCatalogCategories`. The fifth is `placeRequestServiceCatalogItem`. Going by the names, the fetch tools line up with the finding half of your task, covering a single item, multiple items, item search and categories, while `placeRequestServiceCatalogItem` is the one named for placing a request for a catalog item.